Clean logs do not prove that a Claude API conversation is uploading only its new messages. An SDK helper can resend the full history, or abandon threading, and pass no error up to the calling code. The resend happens when a continue, a follow-up call on a message thread, is unable to proceed, and it leaves that call slower than it would have been with no thread at all.